**Mock interview: getting Claude's reports to a user during async tool work**

**Interviewer:** An agent on the Claude API starts two async tool calls, a lint job and a long build. Lint finishes. Claude describes the lint outcome and calls `wait` for the build. What might the application receive?

**Candidate:** Possibly no `text` block at all. The description comes before a tool call, and on some models such text can be returned as a `thinking` block. At the default `thinking.display` on those models, that block is empty.

**Interviewer:** Where are the affected models and settings listed?

**Candidate:** Under the heading Progress updates. The term needs care: there it means a note that Claude writes, whereas for async tools a progress update is a running late result that the application sends.

**Interviewer:** The product has to display these reports. What do you build?

**Candidate:** A tool that sends the user a message. I declare it in `tools` on the first request, just as with the wait tool. The system prompt tells Claude to use it for reports of this kind and to answer in ordinary text when no call is running. The Prompting Claude Fable 5 guide has a sample send-to-user tool, and that sample isn't specific to Claude Fable 5. The prompting guides for Claude Opus 5.5 and Claude Sonnet 5.5 cover the topic under User-facing progress updates.

**Interviewer:** Can you then promise that every report gets through?

**Candidate:** No. The tool, together with the recommended text for answering a wait call, makes it more likely that the application gets Claude's reply or report. Claude can still write text and go on to call `wait`. On Claude Fable 5, the recommended text helps less than it does on the other models.